After a long call with a prospective buyer, a salesperson for an industrial equipment supplier has several things to record: a new person he spoke with, a few notes on what was discussed, and a reminder to follow up next week. He keeps his customer records in Lightfield, a CRM (customer relationship management system), and would like to enter all of this by describing it in ordinary sentences.

The Lightfield plugin for Claude is meant for this. According to its Claude marketplace listing, it lets users access and manage their CRM directly from Claude, and it searches, creates and updates six kinds of records through natural language: accounts, contacts, opportunities, notes, tasks and lists. He can ask Claude to create the contact, add a note about the call, and create a task for the follow-up.